**I believed one call to `pushMessages()` switched the PHP runner into manual mode for the whole conversation. True?**

No, the effect covers a single turn. In the Claude PHP SDK's tool runner (beta), `pushMessages()` flags the state as mutated, and the runner skips its automatic append for that turn only. Every turn whose results you want to customize needs its own call.

Since the runner appends nothing on that turn, you supply both halves, Claude's message first and your tool results second:

```php
$runner->pushMessages(
    ['role' => 'assistant', 'content' => $message->content],
    ['role' => 'user', 'content' => $toolResults],
);
```

In this snippet, `$message` is the current item from `foreach ($runner as $message)`, and `$toolResults` is the array of `tool_result` blocks you built for it.